Two sections of a company report share confusing vocabulary: the medical one mentions a "bug" and the software one mentions "infection vectors". Aisha, a technical writer, worries that an automated lookup would hand Claude the wrong section when a reader asks about engineering.

Claude Academy's retrieval-augmented generation (RAG) example works through this exact case with an imaginary two-number embedding model. The user asks, "I'm curious about the company. In particular, what did the software engineering dept do this year?" The question is embedded as numbers, and the vector database compares it with the stored chunks using cosine similarity, a score from -1 to 1 where values close to 1 mean very similar. The question scores 0.983 with the software engineering chunk and only 0.398 with the medical research chunk. The software engineering chunk is clearly the better match, so the database returns it for Claude's prompt.